A team runs a logistics assistant that reconciles shipping manifests. Its system prompt, skills and harness (the code that loops between the model and its tools) were tuned over many months for Claude Fable 5.1 and Claude Opus 5.5. The plan for moving to Claude Fable 5.2 is to swap the model and ship.

That plan skips a review of the prompts and harness, which belongs in a Claude Fable 5.2 migration. Anthropic's testing found three outcomes for some instructions and interventions built for earlier models: higher cost, side effects, or no effect anymore. The team should reconsider standing instructions to delegate, token budgets displayed to the model, code that edits earlier turns, the "treat that answer as done" lines, instructions to think less, writing style rules, and accumulated notes and memories. Prompt edits belong in new conversations, since resuming a stored one after changing `system` can fail with a 400 error.